The `status` attribute of the `anthropic_beta_external_storage` data source, part of the Anthropic Terraform provider, is read-only and contains four nested attributes, which are read-only as well:

```
status.active
status.available
status.draining
status.pending_configuration
```

The data source represents External Storage, a bucket in an organization's own cloud account to which Anthropic writes inference data from attached workspaces.